**Narrowing the tools Claude has in Claude Code**

Cutting down Claude's tools in Claude Code takes a different flag for each kind of tool. Tools from MCP servers are denied with `--disallowedTools "mcp__*"`. Built-in tools are restricted with `--tools`, which applies to a session running on the machine where you launch it and leaves MCP tools untouched. To allow only shell commands, editing, and reading, run `claude --tools "Bash,Edit,Read"`. An empty string, `""`, removes all built-in tools, while `"default"` asks for the default set. Expect `EndConversation` to be present whenever at least one other tool is left.